Dev, a support lead, wants help drafting answers in a busy Slack escalation channel. Each mention of @Claude returns "This channel is shared across multiple workspaces, and Claude can't verify whether it includes guests, so Claude can't respond here." A colleague suggests asking for the app to be installed in more places.

That remedy belongs to a different Claude Tag reply, the one saying the channel is shared with a workspace Claude hasn't been added to. There, a Slack org admin adds the Claude app to the missing workspace. Dev's message names no missing workspace, so his fix is to use a channel that belongs to a single workspace.

He should choose carefully. A channel created at the Enterprise Grid organization level counts as shared across workspaces even when it appears in only one workspace's sidebar.